**Q: I pay for a Claude subscription every month. Why would I also get charged for using the API? Isn't it all one thing?**

They're two products. Claude paid plans and the Claude Console are separate offerings designed for different purposes, so Claude API usage is billed separately from your paid Claude subscription. The paid plan is what you use to chat with Claude on the web, desktop, and mobile. The Claude Console is Anthropic's developer platform, which provides API keys and access to Claude models for building applications and integrations. One detail to check on your own plan: Claude Max, Ultra, and Team plans include monthly credits for the Claude API.